Shreya learned data validation in Python some years ago and has old habits: a nested settings class inside each model, a familiar decorator for custom checks, and a short method for turning a model into a dictionary. She is now writing input models for an MCP (Model Context Protocol) server and wants to know what to change.

The Python MCP Server Implementation Guide in Anthropic's mcp-builder skill lists three replacements for Pydantic v2. Use `model_config` instead of a nested `Config` class. Use `field_validator` instead of `validator`, which is deprecated. Use `model_dump()` instead of `dict()`, which is also deprecated. In the guide's example, the configuration sits directly on the model as a `ConfigDict`:

```python
from pydantic import BaseModel, Field, field_validator, ConfigDict

class CreateUserInput(BaseModel):
    model_config = ConfigDict(
        str_strip_whitespace=True,
        validate_assignment=True
    )
```